On her first day contributing to an open-source game engine, Yuki noticed that a Claude Code plugin the maintainers rely on was missing from her setup. She typed `/plugin` in her session to open the plugin panel, and the **Errors** tab showed `Plugin "<name>" is on in project settings but isn't installed here`.

Claude Code shows this line when the project's `.claude/settings.json` enables a plugin that hasn't been installed on the machine. The guidance beside the error names the command to use. Yuki runs it in her shell, filling in the plugin's name and its marketplace, the catalog that Claude Code installs it from:

```shell
claude plugin install <name>@<marketplace> --scope project
```

Back in the Claude Code session, she reloads:

```text
/reload-plugins
```

After the reload, the entry is gone from the **Errors** tab and the plugin is listed under **Installed**.